**Two "ccr" sharing types: what's the difference?**

*`claude_ai_ccr_sharing_enabled` vs `claude_ai_ccr_support_sharing_enabled`. Same setting?*

They are different settings, and both concern Claude Code sessions. Each appears as the `type` of an entry in the `updates` array of a `ClaudeOrganizationSettingsUpdated` activity, which Anthropic's Compliance API returns from `GET /v1/compliance/activities`.

`claude_ai_ccr_sharing_enabled` means that the organization's Claude.ai setting for sharing remote Claude Code sessions was changed. `claude_ai_ccr_support_sharing_enabled` means that the setting for Anthropic support access to Claude Code sessions was changed. To find out when support access was switched on or off, match the type that contains `support`.

For both types, `current_value` holds the value after the change and `previous_value` the value before it. Each is an optional boolean that can also be null.